The chat agent ranking in the Claude latency optimization cookbook (November 2, 2026) ordered settings that met the 95% accuracy bar by p50 (median) seconds per task. First place went to Opus 5.5 at low effort with fast mode, prefetch and bigger pages, at 2.3s. Two settings were statistically tied with it: Opus 5.5 low with fast mode plus prefetch (97.7%, p50 2.4s) and Opus 5.5 medium with fast mode plus prefetch and bigger pages (97.9%, p50 2.4s). Each of the eight fastest qualifying settings was Opus 5.5 running in fast mode.